**`parentSettingsBehavior` on an SSH host**

`parentSettingsBehavior` matters when a Linux or macOS SSH host has its own Claude Code managed settings. Unless those settings set it to `"merge"`, Claude Code ignores the read-only rules that Claude Desktop sends for `allowedWorkspaceFolders` entries with `mode` `ro`, along with the sandbox settings that accompany them. In that case Claude Desktop 18.19841.0 or later applies `mode` to Claude's file tools only. With `"merge"`, the host's values still win any conflict, so `sandbox.enabled` set to `false` on the host leaves shell commands unsandboxed.